A permission prompt in Claude Code's main session may come from an agent working elsewhere, and the dialog identifies the agent making the request. Esc refuses only the tool in question. Before release 2.1.186 such requests were denied automatically instead of being shown. This behavior belongs to Claude Code's background subagents.